**My HTTP wrapper for Claude Managed Agents sends `managed-agents-2026-04-01` on everything, and I added the memory beta value alongside it to be safe. Now memory store requests fail with a 400. Why?**

The combination causes the error. Memory store endpoints in Managed Agents use their own beta value as a replacement for `managed-agents-2026-04-01`, and a memory store request that carries both is rejected with a 400. Send only this one on those requests:

```
anthropic-beta: agent-memory-2026-07-22
```

Change the wrapper so that it picks the beta value by endpoint. Agents, environments, sessions, vaults, deployments and deployment runs keep `managed-agents-2026-04-01`. If you call memory stores through the SDK's `client.beta.memory_stores.*` methods, the SDK sets `agent-memory-2026-07-22` automatically.